Sofia wants her startup's editor to pause and ask before it sets up a local Model Context Protocol (MCP) server from a link. Her co-founder objects that no established developer tool interrupts users like that, and asks for precedent.

SEP-1024, the MCP proposal on client security for local server installation created on 2025-07-22, supplies two examples. It reported that Visual Studio Code had addressed the risk of one-click installation by implementing consent dialogs, and that Cursor also supported a consent dialog for one-click local MCP server installation. A consent dialog here is a prompt that asks for the user's approval before an installation command runs. Sofia can point to both clients as tools that had already taken this step when the proposal was written, and to SEP-1024 itself, which made such a dialog a requirement for clients offering one-click configuration.